**Conversations with a first break, as a reporting unit**

"Conversations with a first break" counts the Claude API conversations in which a preserved `thinking` block first failed the prefix check, the test that earlier history is unchanged. Each one is reported together with the turn where the failure began. This unit is used because an invalidated block does not fail just once: it fails again on every later request that replays it. A metric based on entries per request therefore only rises as conversations lengthen, whatever the actual number of history edits was.